Streaming is one of the behaviors to configure on a model gateway, the service that you run to receive model calls from a self-hosted Claude Managed Agents server. The gateway must pass on streamed replies as they arrive. If it doesn't, long replies can fail. Make this change on the gateway before you restart your servers to start using it.